**Developers who already book rooms from the terminal**

At a small game studio, the programmers reserve meeting rooms by typing a terminal command:

```
rooms book --people 6 --at 14:00
```

They use Claude only through Claude Code on their own laptops, and they'd like it to handle bookings. Tomás wonders whether he must build an integration first.

He doesn't. The studio already has a command line tool (CLI), and Claude Code can run that same command on a developer's computer. The existing CLI is the right choice when the people who need a system use only Claude Code on their own computers and the system already has one, because nothing new has to be built.

One caution applies: Claude can do anything the CLI's saved sign-in allows, so Tomás should sign it in with an account limited to what Claude needs.